**Where's (0, 0) in the Zoom Layers API, and what units do positions use?**

The origin is the top-left corner. X increases as you move right and Y increases as you move down, so a larger `y` places an element lower. Units follow the `PixelValue` type, which accepts `"Npx"`, `"N%"` or a raw number:

```typescript
type PixelValue = `${string}px` | `${string}%` | number;
```

As the Layers API reference in the partner-built Zoom plugin (Anthropic's knowledge-work-plugins repository) explains, a value like `"100px"` means CSS reference pixels, `"50%"` is a percentage of the container or view, and a bare number such as `1280` means raw physical pixels.